An integrator writing a permission checker for a call-center tool wants a rule for how Zoom Phone's permission strings are built. He would rather validate them against a pattern than compare them one by one.

The Zoom plugin's granular OAuth scopes reference, in anthropics/knowledge-work-plugins, shows a consistent shape for the Zoom Phone Monitoring Groups and Outbound Calling endpoints:

```
phone:<action>:<resource>:<admin|master>
```

The action is one of `read`, `write`, `update` or `delete`. Every endpoint in those two groups is listed twice, once with an `:admin` scope and once with a `:master` scope. For example, "Update a monitoring group" appears with `phone:update:monitoring_group:admin` and with `phone:update:monitoring_group:master`.

None of the Monitoring Groups or Outbound Calling endpoints is listed with a scope that lacks the suffix. For these two groups, a string ending at the resource name matches nothing in the reference, and his checker can flag it.